The auto-compact size saved to a claude.ai account with `/autocompact` reaches only some Claude Code cloud sessions. Most cloud sessions a user starts, such as those from claude.ai/code, use it as their compaction threshold unless something overrides it, for instance the repository's `.claude/settings.json` or the cloud environment's `CLAUDE_CODE_AUTO_COMPACT_WINDOW` variable. Project threads, cloud scheduled tasks and self-hosted sessions do not use the saved size.